**How to Draw and Read a Sample of Eval Cases**

Reading 400 eval cases in sequence is the wrong way to audit them. In an eval for a Claude API application, the harness and grader can be read end to end as code, while a case set of hundreds is handled in three tiers: programmatic checks on the full set, a close read of a stratified sample, and a per-case LLM auditor. These steps cover the middle tier.

**1. Pick a size.** Draw between twenty and fifty cases.

**2. Stratify when you can.** If cases carry `tags[0]`, spread the draw across its values. Otherwise sample uniformly at random. In Python:

```python
import random
from collections import defaultdict

def draw_sample(cases, n=40):
    if not all(c.get("tags") for c in cases):
        return random.sample(cases, n)
    groups = defaultdict(list)
    for c in cases:
        groups[c["tags"][0]].append(c)
    per_group = max(1, n // len(groups))
    return [c for g in groups.values()
            for c in random.sample(g, min(per_group, len(g)))]
```

Confirm that the result still holds twenty to fifty cases, since many tags or very small groups can push it outside that range.

**3. Apply the per-case checks to each sampled case.** These belong to task design, the part of an audit that examines what is being asked, what counts as correct, and whether the whole set can separate the systems being compared. One such check asks whether two independent domain experts would agree on pass or fail for the same output.

**4. Put raw cases in front of a person.** If an assistant performed the close read, a human should still read a handful directly, because a second set of human eyes catches things that a checklist misses.